Suppose a shipping application lets Claude look up an order. The developer settles in advance that a lookup exists, what it accepts and what it returns, while Claude chooses the moment to use it and the arguments to pass. Claude emits a structured request and executes nothing itself. The developer's code does the lookup and the answer rejoins the conversation; for some other operations Anthropic's servers do the running. On the Claude API, this arrangement is the contract called tool use.